**How to anticipate permission prompts while developing Claude Code plugins and mods**

Claude Code treats several plugin and mod locations as protected paths, which means that each permission mode applies a special rule to writes there: `default` and `acceptEdits` prompt, and `auto` sends the write to a classifier model that reviews actions in your place.

1. **Identify how the code is loaded.** A directory you loaded with `--plugin-dir` is protected, because Claude Code reloads and runs a mod's code from it when a file changes.

2. **Check for an in-place plugin.** On Claude Code v2.1.339 or later, the folder of an enabled plugin that loads in place from a local marketplace is protected. When you start Claude Code inside that folder, the plugin's components are protected.

3. **Note where Claude saves mods.** The mods Claude writes for you go to `~/.claude/dev-mods/`, or to `dev-mods/` in the directory that `CLAUDE_CONFIG_DIR` points to. That directory is protected as well.

4. **Know what `plan` mode does.** Protected-path writes can be allowed in an interactive terminal session with bypass permissions available. In other sessions they are routed to the classifier if it reviews commands during planning, and prompted if it doesn't. For an in-place plugin, an edit to the plugin's files can prompt you even when `plan` mode routes protected-path writes to the classifier.

5. **Read the options on the prompt.** In modes that prompt, a write to `~/.claude/` can offer **Yes, and allow Claude to edit files in its ~/.claude folder for this session**. For the project's `.claude/` folder, the option can be **Yes, and allow Claude to edit files in this project's .claude folder for this session**. Both last for the session only.